**From clinical notes to diagnosis codes**

Producing ICD-10-CM diagnosis codes that are ready to go on a claim, starting from the text of a clinical note, is handled via the ICD-10 connector in Claude for Healthcare. Payers and providers are the audience Anthropic's README lists for this work. The skill that performs it is `icd10-cm`, stored at `skills/icd10-cm` in the plugin. The README provides the plugin as-is for evaluation on test or sandbox systems and says coverage decisions need qualified human review.